An engineering lead at a logistics startup keeps a short inventory of every add-on his team connects to its AI assistant. A developer has asked to use one that helps with user login code, and the lead wants to write down exactly which functions it brings before he agrees.

The add-on is the Clerk plugin in the Claude marketplace, and its listing at claude.com/marketplace/plugins/clerk has a Tools heading with two entries:

```
clerk_sdk_snippet
list_clerk_sdk_snippets
```

A tool here is a named function that the plugin makes available to Claude. Both names refer to Clerk SDK snippets, meaning short pieces of code for Clerk's software development kit. The listing says that the plugin gives access to up-to-date SDK snippets and implementation patterns for sign-in flows, session management and route protection. The lead can record `clerk_sdk_snippet` and `list_clerk_sdk_snippets` as the two tools that the Clerk plugin lists.